**How did Opus 5.5 compare with Opus 5 on real finance-style work, like building a deal model?**

Anthropic ran an internal financial-analysis test built around a proposed merger between two fictional HR software companies. Claude Opus 5.5 built a financial model in Excel and then turned it into an executive presentation on whether the deal made sense at its price. By Anthropic's account, published November 12, 2026, Opus 5.5 finished in 63 minutes, while Claude Opus 5 took 93 minutes on the same task. Anthropic also reported that Opus 5.5 did it at half the cost, with a more thorough model and a presentation that was easier to read.